An `access_denied` result from `auth.claude.com` is one possible answer to your sign-in request, the request that asks who the person is while they sign up from your connector in Claude (beta). Receiving it leaves the flow open. Your authorization server keeps the authorization request that it saved from Claude and shows your login page with a way to cancel. Only a cancellation there leads to a redirect with `error=access_denied`, which uses Claude's `redirect_uri` and `state`.